Two destination files matter when enabling shell completion for the Claude API's terminal tool: `/etc/bash_completion.d/ant` in bash and `"${fpath[1]}/_ant"` in zsh. Once the zsh file is written, a shell restart or the `compinit` line below finishes the job. The scripts themselves come from the `ant` CLI's `@completion` argument:

```bash
# bash
ant @completion bash > /etc/bash_completion.d/ant

# zsh
ant @completion zsh > "${fpath[1]}/_ant"
autoload -U compinit && compinit
```